A holding company runs two Claude Console organizations, one for its bakery chain and one for its packaging business. A developer working on the bakery's internal recipe-scaling tool plans to borrow a bucket earmarked for packaging, then hand it back after a month.

That plan conflicts with how customer-owned storage works in Enterprise Frontier Safeguards (EFS), in beta on Claude Platform. Once a workspace uses your bucket, the bucket is tied to that workspace's organization, and the tie should be treated as permanent.

Settle which organization the bucket is for before saving the workspace's storage selection. Here, the bakery organization should get a bucket intended for it, on Amazon S3 or Google Cloud Storage. Add it on the Claude Console's Data retention page with **Organization** selected, get **Test setup** to pass, and then select it under **Sealed Safety Data storage** for the workspace.